**Q: I've been looping on `/v1/proposals/{chunk_id}` until my OpenShell proposal gets decided, and a teammate says there's a blocking call I should use instead. Are they right?**

They are. The OpenShell Policy Advisor guide from v0.1.2 says to use this endpoint instead of polling:

```
GET /v1/proposals/{chunk_id}/wait?timeout=<seconds>
```

It blocks until the developer decides or the timeout expires. The timeout defaults to 60 seconds and is clamped to the range 1 to 300.

If time runs out, the response has `status: "pending"` plus `timed_out: true`. If the proposal is approved, the response also carries `policy_reloaded: true|false`, which tells you whether the local sandbox has already loaded a policy containing the approved rule.